# Questions and answers on the Zoom plugin's Cobrowse SDK features reference

**Where does the reference live?**
It belongs to the cobrowse-sdk skill of the Zoom plugin, a partner-built Claude plugin kept in Anthropic's knowledge-work-plugins GitHub repository. The plugin's purpose is to help plan, build and debug Zoom integrations.

**Which features of the Zoom Cobrowse SDK does it cover?**
There are four: annotations, privacy masking, Bring Your Own PIN (BYOP) and session control. The reference says that the SDK includes features for privacy, collaboration and customization.

**Which annotation tools does an agent have for marking the shared screen?**
The reference lists Arrow for pointing to elements, Highlight for a transparent highlight, Draw for freehand drawing and Pointer for highlighting the cursor position.

**How is a single HTML element hidden from the agent?**
The developer gives that element the attribute `data-cobrowse-mask="true"`. The reference applies it to a password input, to a text input used as an SSN field and to a `div` such as this one:

```html
<div data-cobrowse-mask="true">Sensitive content</div>
```

**Can a session be halted without ending it?**
Yes. On a `ZoomCobrowse` instance named `cobrowse`, calling `cobrowse.pause()` pauses the session and calling `cobrowse.resume()` resumes it.

**Which call closes the session?**
The method for that is `cobrowse.endSession()`. The reference shows it, like the pause and resume methods, being called with no arguments.